**cURL example for adding a workload authorization grant credential to a vault?**

On self-hosted Claude Managed Agents, where workload authorization grants are in beta, send a `POST` to `/v1/vaults/{vault_id}/credentials` on your server, with an `auth` object of type `wag`:

```bash
curl -sS --fail-with-body "$ANTHROPIC_BASE_URL/v1/vaults/vlt_011CZkZDLs7fYzm3hXhGLUvx/credentials" \
  -H "x-api-key: $ANTHROPIC_API_KEY" \
  -H "anthropic-version: 2026-10-21" \
  -H "anthropic-beta: managed-agents-2026-04-01,self-hosted-2026-12-01" \
  -H "content-type: application/json" \
  -d '{
    "display_name": "Tickets",
    "auth": {
      "type": "wag",
      "mcp_server_url": "https://mcp.example.com/tickets",
      "scope": "tickets:read"
    }
  }'
```

Swap in your own vault ID, MCP server URL and scope. All four headers belong on the request, and `anthropic-beta` carries both beta names. If you use single sign-on, drop `x-api-key` and send `Authorization: Bearer <token>` in its place.